An empty `versions` array together with a null `published_version_id` is the expected result when `GET /v1/compliance/apps/code/artifacts` in the Claude Compliance API lists a Claude Doc or a Claude Sheet. A version of either one contains just the web page used to display it. To obtain the Doc's actual text or the Sheet's actual data, take the Artifact's `id` and request `GET /v1/compliance/apps/code/artifacts/{artifact_id}/content?multi_file_format=zip`.